Wedding photographer Andre is building a gallery app where couples upload their guests' snapshots, and he wants to send a finished album out as a link anyone can open.

Ample Computer, a Claude marketplace plugin for website and app hosting, includes file storage for this. According to its listing, Claude can create storage buckets, which are containers for images, uploads and other files, and can share files with a public link. A bucket would hold the guests' uploads, and a public link would let Andre share the album file.

Seven of the plugin's tools deal with buckets:

- `ample_bucket_create`
- `ample_bucket_credentials`
- `ample_bucket_delete`
- `ample_bucket_get`
- `ample_bucket_list`
- `ample_bucket_publish`
- `ample_bucket_put`

Andre describes what he needs, and Claude runs the hosting through these tools.